Amina is feeding the sound from a Zoom Video SDK session on Linux into a level meter for a podcast studio tool. Her code receives a block of bytes, and she must know how fast the samples come, how wide each is, and how many channels they cover.

The Zoom plugin's Linux Video SDK guide describes raw audio as PCM 16-bit mono, where PCM means raw audio samples. Its figures are:

- Sample rate: 32000 Hz (32 kHz)
- Bit depth: 16 bits per sample
- Channels: 1 (mono)
- Buffer: a `char*` array of signed 16-bit integers

Although the buffer's type is `char*`, its contents are signed 16-bit values. Amina should interpret the data as 16-bit samples on a single channel and configure her meter for 32000 Hz.